An app that calls Claude Haiku 5.5, Claude Sonnet 4.6, 5, 5.5 or 5.6, Claude Opus 4.6, 4.7, 4.8, 5, 5.5 or 5.6, or Claude Fable 5, 5.1 or 5.2 has several cloud options for adaptive thinking, the mode where Claude sizes its own reasoning per request. These fourteen models are supported on Amazon Bedrock (bedrock-runtime), which lists just the Messages API, as well as on Claude Models on Google Cloud (Anthropic managed) and Claude Platform on AWS.